**Q: The clinical-trial-protocol skill's template mentions the NIH Public Access Policy. I'm a first-time NIH-funded investigator, so what does it actually ask of me?**

As described in the example text of `FDA-Clinical-Protocol-Template.md`, from the clinical-trial-protocol skill in Anthropic's anthropics/healthcare repository, the National Institutes of Health (NIH) Public Access Policy ensures that the public can access the published results of NIH-funded research. It requires scientists to submit their final peer-reviewed journal manuscripts that arise from NIH funds to PubMed Central, a digital archive. The trigger for submission is acceptance for publication. The template also lists this policy among those the study must comply with.